**An allow rule that doesn't cover every write**

A build engineer pre-approved file edits with an allow rule, yet one write in Claude Code was still reviewed. He was in auto mode, where a classifier model checks actions in his place, and the target was a protected path, a location for which each permission mode has its own write rule. In auto mode such writes go to the classifier even when an allow rule matches.

Two symlink cases can bring the decision to him instead. A write can prompt him when the protected path is the file that a symlinked settings file points to. A write also prompts him when the symlink check resolves it to a protected path and the path Claude requested isn't itself protected.

Deletes have a separate limit: no allow rule approves recognized `rm` and `rmdir` critical-path removals.